# Five misconceptions about handling multiple tool calls from Claude

A Claude API response from a supported model such as `claude-sonnet-5-6` can hold several `tool_use` blocks, each one a tool call. The application answers them with `tool_result` blocks.

**"Parallel calls have to execute at the same time."** The API leaves execution to the developer. `Promise.all` or `asyncio.gather` is allowed, and so is a loop in order of appearance or any mixture. The computer use tool and the browser use tool are stricter: their batched calls run sequentially.

**"Concurrency is too risky to bother with."** For independent, read-only operations, such as two weather lookups, concurrent execution is usually safe and reduces latency.

**"A call that never ran can be left out of the reply."** It still needs a `tool_result`, with `"is_error": true` and a brief reason. If a sequential batch halts on a failed write, a later call's content might read "Not executed: the preceding write_file call failed."

**"A slow tool must finish before anything is sent back."** Async tools, an optional feature for slow custom tools, let the result block in the next user message carry `status: "running"`. The output is delivered in later messages.

**"Every application needs its own handling loop."** The SDK Tool Runner is recommended for most applications, since it processes multi-call responses and formats the results. A manual loop is for developers who need direct control over execution, such as custom batching, ordering or error handling.